**Remote Control and Remote tool calling toggles (Team plan)**

**Remote Control** and **Remote tool calling** are two toggles at **Organization settings > Claude Code** (claude.ai/admin-settings/claude-code). On the Team plan, an Owner has to turn on both before members can connect a computer to a Claude Code cloud session, which lets Claude use tools and files on that computer. The computer must also run Claude Desktop v19.28495.0 or later on macOS or Linux, and the session must be one the member started outside a project.